Giving an agent a request, cutting it off mid-run and having it iterate against a rubric are three separate ways to direct a Claude Managed Agents session. A user asking for a market summary is passed along as `user.message`. If the agent is still running and needs to be interrupted, the application sends `user.interrupt`. When the summary should go through a rubric-graded iterate loop, the event that starts the loop is `user.define_outcome`.